How far can an uncached agent job fall in cost? On Claude Sonnet 5, Anthropic's 20-issue triage job started at $3.36 USD a run when caching was turned off, and it ended 88% cheaper. The unrounded means put the figure at 87.5%. Neither a different model nor a context lifecycle lever such as compaction was part of that saving. It came from turning on prompt caching and adding input trimming, meaning resized images and tool search, which brought a run to $0.42 USD.